Model support for programmatic tool calling, where Claude calls your tools from code in a code execution container, covers these IDs: claude-fable-5-2, claude-mythos-5-2, claude-fable-5-1, claude-mythos-5-1, claude-fable-5, claude-mythos-5, claude-mythos-preview, claude-opus-5-6, claude-opus-5-5, claude-opus-5, claude-sonnet-5-6, claude-sonnet-5-5, claude-sonnet-5, claude-haiku-5-5, claude-opus-4-8, claude-opus-4-7, claude-opus-4-6, claude-sonnet-4-6 and claude-opus-4-5-20251101. Claude Haiku 4.5 is an exception to watch for: it accepts `code_execution_20260120` and later tool versions, yet it does not support programmatic tool calling.